A team running a podcast transcription tool has its AWS key created and every IAM permission in place. Before scheduling the change that links the key to a workspace, the developer wonders whether anything on Anthropic's side could still stop it.

Two conditions can. For customer-managed encryption keys (CMEK) on Claude Platform on AWS, the Compliance API must be on, and Anthropic must have approved the organization for Access Transparency. If these conditions aren't met, Anthropic can refuse to attach the key.

The second item is an approval that Anthropic grants, so the developer can't supply it by editing the key policy or an IAM role. He should confirm that the Compliance API is on and that the Access Transparency approval has been given, then attach the key.